Document summaries and multi-step coding sessions are different kinds of traffic, and on Claude Platform nothing requires them to share a model. What should stay fixed is the model inside any single conversation, from its first turn to its last. The decision is therefore made up front, according to the kind of traffic that the conversation belongs to. This is choosing the model per conversation rather than within it.